**What Claude for iOS reads from your iPhone's apps**

The Claude app for iOS can work with system apps such as Messages, Mail, Calendar, Maps, Reminders and Location Services. The integration is supported on all Claude plans, with two exceptions: members of Team and Enterprise plans can't use the location tool at this time, and health features are a beta limited to Pro, Max and Ultra plans in the US.

One rule governs data access: Claude takes only what a specific request needs. Your current location is used only when it is relevant to what you asked. From the calendar, Claude uses event details so that it can check your availability and create or modify events. From Reminders, it uses existing lists and items so that it can add or manage tasks.

Messages and email are narrower still. Claude does not read your existing texts or emails; it only creates new content. Because a draft is handed over through the device's built-in sharing system, drafting requires no permission.

Health data has two conditions, and both must hold: you ask a question that requires the information, and you have granted permission. The covered categories are activity, workouts, vital signs, body measurements, sleep and nutrition, and Claude requests access to specific categories when it needs them. It can read Apple Health data but cannot write or modify entries. Claude is not a medical device and cannot give medical guidance, so consult a licensed professional.

All of these connections run through the sharing and permission systems built into the device, the same secure methods you use with any iPhone app.